`documents-reader-cli` is the reader agent for the CLI transport in the Claude for Healthcare contracts skill, and the README calls it knowingly the weaker path. It needs a shell to reach the engine, so it gets `Bash(node:*)`. That scope means a `curl` or `rm` in a poisoned contract is refused, and the agent has no ToolSearch with which to find another server. However, `node -e` can run anything, so the setup raises the cost of an injection without containing one. The README recommends the MCP path when it is available.